`/plugin install <plugin>@<marketplace-name>` installs a plugin from a named marketplace (a catalog of plugins) in a Claude Code session. For a third-party marketplace it is the second of two commands, because the marketplace's repository has to be added first:

```
/plugin marketplace add <owner>/<repo>
/plugin install <plugin>@<marketplace-name>
```

Anthropic doesn't review third-party marketplaces, so "Plugin security and trust" is worth reading before the first command.